**Q: Writing an incident report and I need to state which Claude API version our PHP backend was calling. We never configured one. We run a 1.x release of `anthropic-ai/sdk`.**

Look at the major version number of the SDK. Every request to the Claude API uses an API version, and the Anthropic PHP SDK sends the one that was current when its major version was released. Version 1.0.0 was the first release to use `2026-10-21`, so that is the API version to record for a 1.x install. Releases before 1.0.0 do not use `2026-10-21`. If several services are involved, check the installed major version of the package in each one.